To avoid alarming users, Amara made her note-taking server answer politely when a note is missing: it reports success and hands back an empty list. A colleague's client then showed a blank note, and nobody could tell whether the note was blank or gone.

The Model Context Protocol (MCP) proposal SEP-2164, created on 2026-01-28 and now Final, forbids this workaround. An MCP server MUST NOT return an empty `contents` array for a resource that does not exist. An empty array has two possible readings: the resource is there but holds no content, or there is no such resource.

Amara should return a JSON-RPC error with code `-32602` (Invalid Params) for the missing note, and its `data` field SHOULD include the `uri` that was not found. The current MCP specification remains the authority for later changes.